`tool_choice` allows just `auto` and `none` in a request that uses extended thinking, the deprecated `"enabled"` thinking type on Claude Platform. The general rules for thinking with tool use apply to such a request as well. Three sampling parameters are also affected: `temperature`, `top_p`, and `top_k` are limited for as long as thinking is on.